A session created by a Remote Control server, a background session, or an agent team teammate in a split pane is launched by Claude Code rather than by you. Removals of critical paths, such as the working directory itself, still get their normal prompt or denial in these sessions because they begin without `CLAUDE_CODE_EVEN_MORE_DANGEROUSLY_SKIP_PERMISSIONS`. For unprompted removals in `bypassPermissions` mode, launch `claude` v2.1.311 or later yourself from a shell with the variable set, and only in an isolated environment where destructive deletes like `rm -rf ~` are an acceptable loss.